**Q: I'm writing a type for the Compliance API's generated-file metadata response. I assumed every field would always be populated. Is that safe?**

No. In the Claude Compliance API, `GET /v1/compliance/apps/chats/generated-files/{claude_gen_file_id}` returns a `GeneratedFileRetrieveResponse` object, which describes a file the assistant created via tool use. It has seven fields, and five of them can be null:

- `id: string`
- `claude_chat_id: string or null`
- `created_at: string or null`
- `filename: string`
- `md5: string or null`
- `mime_type: string or null`
- `size_bytes: number or null`

Only `id` and `filename`, the display name of the generated file, are always strings. Your type should mark `claude_chat_id`, `created_at`, `md5`, `mime_type` and `size_bytes` as nullable.